**Q: Upgrading our Claude model purely for cost. Change the model string and ship?**

The motive doesn't shrink the job: a cost-driven upgrade on the Claude API is still a migration, with three pieces of work.

1. Handle the new model's breaking changes.
2. Re-run your prompt audit, meaning the review of prompts, skills and tool descriptions.
3. Re-sweep effort, that is, test the workload at several effort settings, starting from the new model's default.

The third step starts at the new default because the default and the supported range of effort vary by model. It is also where savings tend to appear: in Anthropic's published runs, the cheapest upgrade was often the newer model at a lower effort setting.